`viewMode` sets the transcript view that Claude Code starts in, and it takes one of three strings. `"default"` is the normal transcript with truncated tool output. `"verbose"` is the transcript with full tool output. `"focus"` shows only your last prompt, a one-line summary of tool calls with edit diffstats, and the final response. In the terminal, focus view needs the fullscreen renderer, which is Claude Code's flicker-free alt-screen renderer.

```json
{
  "viewMode": "focus"
}
```